Hana, a data engineer, has old OpenAI Codex settings on her machine and is wary of pulling them into Claude Code unseen. She wants to look first, then proceed without clicking through choices.

Claude Code's `/import` command, which carries over configuration from Codex, Google Gemini CLI or Cursor (Cursor needs v2.1.265 or later), has a flag for each step. `--dry-run` previews the import without writing anything, and `--yes` skips the interactive picker:

```
/import codex --dry-run
/import codex --yes
```

In non-interactive mode with `-p`, `/import` lists what it found and gives her the command that confirms the import.

The command is unavailable on Amazon Bedrock, Google Cloud's Agent Platform, Microsoft Foundry and Claude Platform on AWS, through a Claude apps gateway, and when feature-flag fetching is turned off.